**Q: @Claude could see our logs when I asked in the on-call channel, but the same request failed in another thread. I'm the same person, so what changed?**

The channel changed. With Claude Tag (@Claude in Slack), access follows the channel, not the person. The Owner of your Claude organization scopes its access bundle, its own service-account credentials, to the workspace or to specific channels, so a failed probe in a thread probably means you're in a channel outside that scope. The On-Call Kit applies the same rule to its optional weather routine: both the channel it posts to and the Slack canvas holding its report page must be inside the bundle's scope.